To run a shell command inside an OS-level sandbox, a developer hands the command to `srt`, for example:

```bash
srt "cat README.md"
srt "curl anthropic.com"
```

The `srt` command belongs to Anthropic Sandbox Runtime, a standalone sandbox implementation that is usable as a library as well as a CLI tool. Getting it onto a machine takes one global npm install of its package:

```bash
npm install -g @anthropic-ai/sandbox-runtime
```